Connecting a server or cluster is the option Claude Science (beta) offers for large files, large jobs, or GPUs, in place of running code on your computer through the Claude desktop app. Your own Apple silicon Mac or Linux computer can be connected in the same way. Claude then works with large files where they already are and can use that computer's GPU, although a Mac needs extra setup for the GPU. On Windows, the connection goes to Windows Subsystem for Linux (WSL). On Team and Enterprise, these connection options aren't available to every organization yet.